**Worked Example: A Contribution Request in the learning-output-style Plugin**

The README of Anthropic's learning-output-style plugin includes an invented exchange that shows how the plugin means Claude to hand code to a user.

**Setup.** Claude reports that it has set up authentication middleware. The plugin instructs Claude to prepare the context and location for the user's contribution rather than implement everything itself.

**The decision.** Claude frames session timeout behavior as a security vs. UX (user experience) trade-off and asks whether sessions should auto-extend on activity or have a hard timeout. User experience decisions are one of the categories that the plugin reserves for the user. The others are business logic with multiple valid approaches, error handling strategies, algorithm implementation choices, data structure decisions, and design patterns and architecture choices.

**The request.** Claude names the place and the function: "In `auth/middleware.ts`, implement the `handleSessionTimeout()` function to define the timeout behavior."

**The guidance.** Claude explains both sides: "auto-extending improves UX but may leave sessions open longer; hard timeouts are more secure but might frustrate active users."

**The contribution.** The user writes 5-10 lines implementing the preferred approach, which is the size of contribution that the plugin tells Claude to look for.

The plugin also calls for educational insights before and after code is written. They use this format, with a header line, 2-3 points, and a closing rule:

```
`★ Insight ─────────────────────────────────────`
[2-3 key educational points about the codebase or implementation]
`─────────────────────────────────────────────────`
```